Mei's study-flashcard widget already renders in Claude, and her last ticket before launch reads "make it look like it belongs there." She wants an order of work instead of trial and error.

For an MCP App that already has a registered UI resource and an `App` instance from `@modelcontextprotocol/ext-apps`, matching Claude's theme takes two steps. First, she lets the host background show through: she leaves the body background unpainted, declares `color-scheme` in the document head, and requests a borderless frame with `prefersBorder: false`. Second, she applies the host style variables at runtime. These are CSS custom properties that Claude passes in the `hostContext` object during the `connect()` handshake, and `applyHostStyleVariables` writes them onto `:root`. A developer who has no UI resource or `App` instance yet starts with the MCP Apps SDK Quickstart before either step.